Each morning, a clinic director named Rafael copies Claude's meeting prep notes out of his one-on-one chat and pastes them to his executive assistant, who manages his day. On Fridays he does the same with the recap.

The copying exists because only Rafael can read his direct message (DM) with Claude Tag. When someone else should see the posts, a channel of his own fits better. The same routines, meaning the recurring posts he described to Claude once, can run in a channel with only him and Claude in it. People he invites, such as his assistant, can then read the posts there.

One thing differs from the DM. To use Rafael's own calendar, email or documents in that channel, Claude asks his permission, accesses them as him, and lets him preview what it will post before it appears.